**`transcript_read_server_busy` and the too-large 400 compared**

`transcript_read_server_busy` appears in `error.details.error_code` of a 429 that the Compliance API local session messages endpoint (Claude Enterprise) might return on a very large session. It does not indicate that the organization exceeded a rate limit. Wait for the number of seconds in the `retry-after` header, then send the request again unchanged, with the same `page` value if it had one. Very large sessions can also produce a 400 stating that the page is too large to read, and that request must not be retried.